The Tasks and Events Working Group of the Model Context Protocol (MCP) includes conformance testing in its definition of success. One of the five success criteria in its charter is conformance test coverage for the new primitives. The group develops Tasks and specifies how servers proactively notify clients of state changes. The testing criterion sits alongside others, such as an accepted SEP (a specification proposal) for the trigger/callback mechanism.